**How do I hand Claude a plain string as a document it can cite (C#)?**

*My reference material is just text in memory, no PDF. What does the block look like, and does it need its own message?*

Use a `DocumentBlockParam` with a `PlainTextSource`, passing the text to that type's constructor. Add a `Title` and enable citations, which tie Claude's answer to the passages it cites. In the Anthropic C# SDK, the document shares one `List<ContentBlockParam>` with the question, so a separate message isn't needed:

```csharp
new UserMessageParam
{
    Content = new List<ContentBlockParam>
    {
        new DocumentBlockParam
        {
            Source = new PlainTextSource("The grass is green. The sky is blue."),
            Title = "My Document",
            Citations = new CitationsConfigParam { Enabled = true },
        },
        new TextBlockParam { Text = "What color is the grass?" },
    },
},
```

Citations to a plain text document come back as `CitationCharLocation`.